# How to run the "week away" tests from Anthropic's Founder's Playbook

Anthropic's Founder's Playbook for building an AI-native startup gives Scale-stage founders two exercises built on one question: what happens to this workflow if the founder is unavailable for a week? Scale is the stage after Idea, MVP and Launch, when a company goes from thousands of users toward millions.

**Test one: find the founder bottlenecks**

1. Ask Claude for a bottleneck map, which is a list of every workflow, decision and approval currently routed through you.
2. Have Claude extrapolate what happens to each item during a week of your absence.
3. Note which ones stall. The playbook reads these as the places where you remain hands-on enough to derail progress.
4. Compare them with your list of the things only you should be doing at this stage.

**Test two: check that the systems can scale**

1. Map your current workflows with Claude and pose the same one-week question.
2. Treat each stalled workflow as a sign that its handoff criteria, escalation paths or exception handling need tightening.
3. Ask Claude to analyze the failure points and recommend fixes.
4. Update or replace the affected Claude Cowork automations as necessary.

Those automations carry weight with enterprise customers. The playbook assigns Claude Cowork the operational layer of enterprise support, covering ticket routing, escalation workflows, documentation updates set off by product changes, renewal tracking and the reporting cadences that enterprise customer success relies on. It says that Claude, Claude Code and Claude Cowork in combination let a small team show the support posture of a much larger organization, and that a startup has to demonstrate this posture to sign a multi-year enterprise contract.